The Sonnet version matters when an application wants to append system context to a live Claude Managed Agents session. With Claude Sonnet 5.5 or later as the agent's primary model, a `system.message` event is supported. With Claude Sonnet 5, or any other primary model outside the supported set, the event fails validation and is rejected. The error reported in that case is named `model_does_not_support_mid_conversation_system`.